The builder of an interactive fiction game gets a Claude API 400 saying a thinking block at `messages.1.content.0` is "bound to a different conversation." He deletes that block, as the message suggests, and resends. The same error returns, now pointing further down the history.

The block failed the prefix check because something before it changed, and removing it alone isn't enough: the error moves on to the next invalid block. To clear it by hand:

1. Remove the block the error names.
2. Remove every `thinking` and `redacted_thinking` block after it.
3. Keep every other block and send the request again.

The removed blocks must stay out; he shouldn't put them back later. One exception widens the removal. If the history holds `role: "system"` messages, or two messages of the same role in a row, he removes every `thinking` and `redacted_thinking` block.